A trivia-night app publishes its question-writing guide as a skill, sample answers included. The developer typed the guide into the Terraform configuration, and now the full text shows up again inside the state file, where she doesn't want a copy.

In the Anthropic Terraform provider (beta), `anthropic_skill` publishes a folder of files, and each `file` block sets `path` plus exactly one of `content` or `source`. Text given as `content` is stored in state. For a file given as `source`, the path of a file on disk, state keeps only the hash. She moves the text into a file and points to it:

```hcl
file {
  path   = "trivia-writer/SKILL.md"
  source = "skills/trivia-writer/SKILL.md"
}
```

The top-level folder in `path`, here `trivia-writer`, must match the `name` in the `SKILL.md` frontmatter. Binary files also work with `source`.